A library's code may be reachable before any boundary because the application embedding it never configures one. Deciding whether that counts as deliberate requires a reference point, and for libraries and frameworks that reference is the documented default posture, which is read as the developer's intent. Such code therefore goes in the intended-early class with a note explaining the case. The rule comes from the early reachability audit, stage 2 of the Claude Security plugin's attack-surface-analysis skill.